**Q: Isn't MCP basically limited to Python and TypeScript? My team writes Ruby and a bit of Swift.**

No, the coverage is much wider than those two. Official Model Context Protocol (MCP) SDKs are available for ten languages: TypeScript, Python, C#, Go, Rust, Ruby, Swift, Java, PHP and Kotlin. Both of your team's languages are on that list, and in the 2026-07-28 MCP documentation the Ruby and Swift SDKs sit in Tier 1 of the SDK tier classification, alongside Python and TypeScript. Every one of the ten lets you create MCP servers and build MCP clients. The SDKs adopt new protocol revisions on their own schedules, so check which revisions the Ruby and Swift SDKs support.